**Q: Any command for spotting prompt instructions aimed at old models? Working through single-agent-loop-kit upkeep.**

Yes. The upkeep step of Anthropic's single-agent-loop-kit has you run this command after you have cleared the leftover rules from the system prompt:

```
/claude-api prompt-audit
```

Point it at three things: the system prompt, the skills and the tool descriptions. It flags instructions that were written for older models and proposes a diff. The audit is not limited to whoever looks after the system prompt, because each team can also run it on its own skills. What the audit proposed is later reported in the check-in that closes the step.